**Troubleshooting: credentials work for one Claude offering on Google Cloud but not the other**

**Situation.** A team already calls Claude Models on Google Cloud (Google managed), where Google operates Claude in Agent Platform. It now tries Claude Models on Google Cloud (Anthropic managed) with the same Application Default Credentials and finds it has no access.

**Explanation.** Both offerings accept Google Cloud credentials, Application Default Credentials among them. Access does not carry over, because each offering is granted separately through IAM roles of its own.

**Check the roles.** The Anthropic managed offering grants access with `roles/claude.admin`, `roles/claude.user`, and `roles/claude.viewer`. The Google managed offering relies on Agent Platform IAM roles.

**Check the project setup.** The Anthropic managed offering has a new Anthropic organization for the project. For a team moving the opposite way, no Anthropic organization is involved, but the Google managed offering needs `aiplatform.googleapis.com`, the Agent Platform API, enabled.

**Check the destination.** Anthropic managed requests are sent to `claude.googleapis.com`. The URL must include the workspace ID and end in a Claude API path such as `.../invoke/v1/messages`.

**Check the SDK client.** The Anthropic managed client in the Anthropic SDKs is `AnthropicGoogleCloud`, with these names in other languages:

| Language | Client |
| --- | --- |
| C# | `AnthropicGoogleCloudClient` |
| Go | `googlecloud.NewClient()` |
| Java | `GoogleCloudBackend` |
| PHP | `Anthropic\GoogleCloud\Client` |
| Ruby | `Anthropic::GoogleCloudClient` |

Each name contains `GoogleCloud`, written entirely in lowercase in Go.

**Check the console.** Look for the option labeled **Anthropic managed** in the Google Cloud console. The offering is managed in the Claude Console at `platform.claude.com`, opened from the Google Cloud console. Model Garden lists the Claude models of the Google managed offering, which is managed in the Google Cloud console.